# Decision guide: which latency lever fits a Claude API agent

**Does the task have a limit in seconds?** Models such as Opus 5.5, Sonnet 5.5 and Haiku 5.5 have no internal clock, so one second and ten minutes are indistinguishable to them. Add a line like `elapsed 12s / 60s` to the end of the newest user message before each request. The model paces itself to the limit and usually finishes well inside it. Pair the clock with a timeout in code.

**Are the tasks short, with few calls?** Then a clock or a task budget (a token allowance shared by every request in the loop) adds little, since the model has little to pace. The agent in the Claude Cookbook's Latency Optimization guide (November 2, 2026) skipped both for that reason. It kept a timeout, a turn cap, `max_tokens` and a message warning the model of its last call.

**Is someone watching while the model thinks?** Put something on screen:

- a thinking summary, from `display: "summarized"`;
- the `"updates"` display, which is in beta and needs the `thinking-display-updates-2026-08-18` header;
- a status line such as "Searching the ledger…", which needs no API setting.

Sonnet 5.5's `between_tools` thinking setting, available at `high` effort or below, skips the up-front think instead of showing it. Check accuracy on your evals if you use it.

**Are there too many levers to test together?** Narrow the field the way the same guide did. Sort levers into three groups: those with no negative impact on cost or accuracy, those that don't fit the use case, and those that need testing. Run every combination of the shortlist, then let each product take the fastest setting that clears its quality bar. The guide targeted p90 time to first token (TTFT) for a phone line and p50 time to last token (TTLT) for a chat agent.